**Q: I only need a bot that works in Zoom Team Chat. What's the least complicated way to authenticate it?**

Use Client Authorization, also called the Chatbot flow. The OAuth flows guide of the Zoom plugin, in Anthropic's knowledge-work-plugins repository, calls it the simplest Zoom OAuth flow because the app just requests a token with its credentials. It posts `grant_type=client_credentials` to `https://zoom.us/oauth/token`, sending its Client ID and Client Secret in a Basic `Authorization` header.

That simplicity comes with limits. The flow is restricted to Team Chat bot operations, and its scope is primarily `imchat:bot`. It also issues no refresh token, the credential an app would otherwise trade for a new access token. When the old token expires, the bot has to request a new one.